An Enterprise organization starts without shared boards while a Team organization starts with them, because the default for Claude Whiteboards differs by plan: off for Enterprise, on for Team. Enterprise organizations switch it on under Organization settings > Artifacts. Pro, Max, and Ultra plans also have access to this beta, which works on Claude Mobile, Claude Desktop, and the web. People using Claude for Teachers can't use whiteboards yet.